**In what order do thinking and answer blocks arrive? I'm writing a C# helper that extracts just Claude's reply.**

Thinking comes first. When a Claude response includes thinking, `Content` holds one or more `ThinkingBlock` items ahead of the `TextBlock`. Since there can be several of them, a fixed position is a poor way to locate the answer. Have your helper select by block type, which the Anthropic C# SDK supports in two ways. One is `TryPickText`:

```csharp
foreach (var block in response.Content)
{
    if (block.TryPickText(out TextBlock? text))
    {
        Console.WriteLine(text.Text);
    }
}
```

The other is LINQ: `response.Content.Select(b => b.Value).OfType<TextBlock>()`. Both pass over the thinking blocks, however many precede the text.